Claude Code cloud sessions are not covered under Anthropic's Business Associate Agreement (BAA), whether they start from Claude Code on the web, from Claude Desktop, or from this command:

```
claude --cloud
```

Claude Code in the Claude mobile app is also uncovered. The same holds for four beta features: Claude Code Review, Claude Code Security, Claude Code Computer Use and Claude Code Remote Control.